Every Monday, a communications officer retypes the same formatting rules into Claude before asking for the weekly newsletter. She wonders which instructions should be typed each time and which could be set up once.

According to Anthropic's "Skills explained" guide, typed instructions are prompts, which are reactive and ephemeral. They suit one-time instructions, immediate context and conversational back-and-forth. Skills, folders of instructions, scripts and resources that Claude loads when relevant, suit procedures or expertise needed repeatedly. The guide calls Skills proactive, because Claude knows when to apply them, and persistent across conversations.

The two complement each other: Skills provide foundational expertise, and prompts add specific context and refinement for each task. The officer would put her recurring formatting rules in a Skill, then use prompts for this week's topics and for adjustments such as "Make that tone more professional".